**Q: I blocked a site in the firewall around our self-hosted sandbox, but the agent fetched a page from it anyway. How did it get out?**

If the agent used its web fetch tool, the request never passed through your firewall. In Claude Managed Agents (beta), the web tools `web_search` and `web_fetch` run on Anthropic's servers, even when the sandbox is self-hosted. Firewall rules on your infrastructure therefore have no effect on them.

Restrict these tools with their domain lists instead. The recommended setup is an `allowed_domains` allowlist on each tool. For `web_fetch`, list only the sites the agent needs. For `web_search`, list the sites you want results from.